**Q: Every model I've tried scores 0% on one of my tasks. That just means it's a really hard one, right?**

Probably not. The audit guide of the eval-audit-and-sweep skill, in Anthropic's anthropics/cwc-workshops repository, says a 0% pass rate across all models is more often a broken task than a genuinely hard one. A task with no known passing answer may be unsolvable as posed. The guide's check is whether each task ships with at least one worked solution or gold answer (the reference answer) that actually passes the grader. To spot-check this, run the reference solution through the grader and see whether it passes.